**My report in Google Drive has charts pasted in as pictures. Claude summarized the text but ignored them. Bug?**

That's expected behavior. When Claude reads a file through the Google Drive connector, it extracts text content only, and images embedded in documents are not processed.

On the reading side, the Google Drive connector can search and retrieve Google Docs, and it can read Sheets, Slides, PDFs, images, and MS Office files. It can look up a file's metadata and preview it directly with no search needed first. Claude can also view file permissions and list recent changes to your Drive. For the report, any finding that appears only inside an embedded picture won't reach Claude.